**Checking your branch for bugs without leaving a Claude Code session**

A developer who wants Claude to look over a branch's changes for correctness bugs can ask for that at the Claude Code prompt. Claude goes through the changes and returns its findings to the conversation the developer is already in. The command for this is `/code-review`, entered in the current session. Typing the shorter `/review` has the same effect, because `/review` is an alias of `/code-review`.

```text
/review
```